Ads Creation & Copy - Automations.app includes testing and auditing tasks alongside its ad writing, according to its listing in the Claude marketplace. The plugin drafts retargeting copy and plans creative A/B tests, which compare versions of an ad. It also audits two things: landing-page message match and conversion tracking.